**I give Claude an XML template and leave the fields empty. How do I say that one field should be short prose and another should be bullets?**

Write that guidance inside the fields themselves. In an example template, the placeholder text between the tags can describe the length and style you want for each field:

```text
<overview>A 50-word summary.</overview>
<strengths>- Bullet points</strengths>
<strategy>A 30-word strategic response.</strategy>
```

Read this way, `<overview>` asks Claude for a summary of 50 words, `<strengths>` asks for a list marked with hyphens, and `<strategy>` asks for a 30-word strategic response. Each instruction sits at the spot where it applies, so the sample in your prompt conveys both the structure and the per-field expectations.